A freelance illustrator named Tobias needs an agreement for a book cover commission, but he has no template and little patience for laying out forms by hand. The Jotform Sign plugin for Claude lets him begin with a simple prompt in natural language, meaning an ordinary written request, and it generates an agreement, form or other signable document from that request. The document can then be adjusted through conversation. Tobias can ask for different fields, name the recipients, set the signing order so that the publisher signs before he does, and shape the workflow. In Jotform Sign, generation from a prompt comes first and customization by chat follows, all inside Claude.